**Q: We run everything on Kubernetes. Is there a supported way to install the in-network half of Claude Platform's MCP tunnels there?**

Use the Helm chart that Anthropic provides. It installs the tunnel stack, the software that runs inside your network and dials in with the tunnel token, on a Kubernetes cluster. Creating a tunnel in the Claude Console isn't sufficient by itself: no traffic flows until that stack is running and connected.

The Helm deployment supports both ways of authenticating to the Tunnels API. With programmatic access (recommended), the stack uses Workload Identity Federation to fetch the token and register a CA certificate automatically. In the manual flow, you supply the token and your server certificate as secrets. For a single host, Docker Compose is the alternative. MCP tunnels on Claude Platform are in research preview, so request access first.